After submitting his first change to a public project, a graduate student in education receives a blunt review and is unsure how he is expected to respond. The project is Anthropic's GitHub repository anthropics/k12-teacher-skills, which holds the agent skills included with Claude for Teachers.

The repository's Code of Conduct lists five expected behaviors:

- Use welcoming and inclusive language.
- Respect differing viewpoints and experiences.
- Accept constructive criticism gracefully.
- Focus on what is best for the community and the project.
- Show empathy toward other community members.

The third item speaks to his case: constructive criticism should be accepted gracefully. The same five expectations apply to the reviewer, who is also asked to use welcoming language and show empathy. If the two disagree about the change, the anthropics/k12-teacher-skills Code of Conduct asks each to respect the other's viewpoint and keep the project's good in view.